**Q: I've been assuming that when a Claude for Legal contract skill marks up an agreement in Word, I can go through it change by change, like a colleague's redline. Is that right, or do I have to take the whole rewrite?**

You have it right. According to the README of Anthropic's claude-for-legal repository, the contract skills produce tracked changes in the Claude for Word sidebar, and a reviewer accepts or rejects each change exactly as they would for a human markup. The README also says that the document's numbering, defined terms, cross-references and styles are preserved. Accepting or rejecting remains the lawyer's job, since everything the plugins produce is a draft for attorney review.